Modern Web Guidance is a plugin listed in the Claude marketplace. It places up-to-date web platform expertise directly into the context of a coding agent, so that the agent works from the latest web best practices. The plugin's marketplace listing says that it is backed by the Google Chrome team and sums up its aim as "Keep your coding agent up to date with the latest web best practices".